**Splitting our Google Cloud project into "trusted" and "experimental" workspaces: worth doing for security?**

*A teammate proposed it so that our self-hosted Claude Managed Agents worker for experiments can't touch the production side. Both workspaces would live in the same project. It sounded reasonable to me.*

That split won't give you the restriction your teammate expects. With Managed Agents (beta) on Claude Models on Google Cloud (Anthropic managed), adding workspaces inside one Google Cloud project leaves the worker's reach unchanged. The worker's IAM role applies to all workspaces in the project, so the experimental worker can reach the "trusted" workspace as well as its own. If the experimental workload runs untrusted code, move it into a different Google Cloud project, and use a separate project for each further untrusted workload.